A `compaction` block without a summary (`content` is `null`) leaves three ways forward on a Claude API message thread that uses beta threshold compaction, the `compact_20260112` edit. The first is to send the same request again; for a continue request, `previous_message_id` stays unchanged. The second is to write your own summary of the conversation, an option to avoid while an async tool call is still running. The third is to send the full conversation without `thread`, and a request of that kind accepts `instructions`.